To register an MCP server with Claude Code, choose the method by scope: for one project, define it in `.mcp.json` at the root of the repository, and for your user account, run `claude mcp add --scope user`. One tempting location does not work. Servers placed in `settings.json` never show up, because Claude Code doesn't read the `mcpServers` key from that file.